**Users who must sign in again after a Console limit is turned on**

Some Claude Desktop users have to repeat **Sign in with Claude Console** when an administrator starts enforcing the list of allowed Claude Console organizations. The affected devices are those still running on a personal API key that a Claude Desktop version before 3.1623.0 created during sign-in. The setting that triggers the new sign-in is `enforceConsoleSignInOrgList` with the value `true`, which Claude Desktop 5.11492.0 or later honors. The device's next sign-in doesn't create a key.